Anthropic-signed workload authorization grants belong to the hosted Claude Managed Agents service and have no place on a self-hosted Claude Managed Agents server. The reason is that the self-hosted server acts as its own token issuer. An application that relied on these grants should have the server sign a token for each agent instead.